`budgetTokens(N)` on `ThinkingConfigEnabled.builder()` gives Claude a fixed number of tokens for thinking in the Java SDK, and newer models have moved away from it. Opus 4.6 and Sonnet 4.6 treat it as deprecated. Fable and Mythos 5/5.1/5.2, Opus 4.7+ and Sonnet 5+ have removed it, and the Claude API answers with a 400 if it is sent. All of these models should use adaptive thinking, in which Claude sizes its own reasoning:

```java
.thinking(ThinkingConfigAdaptive.builder().build())
```